The Claude for Government organization setup wizard has five steps, in this order:

1. **Welcome**
2. **Seat tiers**
3. **Seats & credits**
4. **Products**, which is marked **Optional** in the step list
5. **Finish**

Organization owners move through these steps to put in place the items their team needs before it can use Claude.